**Do I need a support ticket to learn why my workspace is ineligible?**

*Honestly I was about to email someone. I picked a workspace on the Data retention page, and the Enterprise Frontier Safeguards option is marked Ineligible.*

Look at the badge first. When the Claude Console marks a workspace's **Enterprise Frontier Safeguards** card **Ineligible**, the badge has a tooltip, and that tooltip tells you two things: why the card is ineligible and what to do about it. Open it and follow the action it names. Enterprise Frontier Safeguards is in beta on Claude Platform, and the tooltip is where the Console gives the explanation for the card you're viewing.